A frontend developer uses Claude Code in VS Code with a connected tool server that needs her to sign in through a web page. She also reloads her window often, sometimes in the middle of a turn, and dislikes finding the turn continuing in Manual.

Claude Code 2.1.346 addressed both in VS Code. It added support for MCP servers that ask the user to open a link, such as a sign-in page. It also changed a turn that a window reload interrupts: the turn now goes on in the mode she sent it in, instead of in Manual.

The release changed the usage bars too, so they warn at the same percentages as claude.ai. She gets all three by updating to 2.1.346 or later.